Suppose `autoMemoryEnabled: false` has turned off auto memory in Claude Code and you need it active anyway. An environment variable can override that setting and force the feature on. The same variable can also do the reverse and stop Claude from creating or loading any auto memory files. It is named `CLAUDE_CODE_DISABLE_AUTO_MEMORY`: use `0` to force auto memory on and `1` to disable it.

```bash
export CLAUDE_CODE_DISABLE_AUTO_MEMORY=0
claude
```